Copy-pasteable commands, concrete steps and paths that really exist make the instructions in a CLAUDE.md file executable, and that earns 15 points out of 15. At the other end, vague or theoretical writing earns nothing. The two middle scores are 5, for some vague instructions, and 10, for content that is mostly actionable. These levels define the Actionability criterion in the quality rubric of claude-md-improver, the auditing skill in the CLAUDE.md Management plugin.